**What does "Test setup" actually gate?**

*Bucket is created on our cloud side. Can I skip the test and come back to it?*

Skipping it blocks you. With Enterprise Frontier Safeguards (EFS, beta) on Claude Platform, workspaces can use a customer-owned bucket only once **Test setup** passes. That's also why it's the first thing to verify if the bucket can't be selected while you're creating an EFS workspace.

Follow the steps for your provider. For Amazon S3, work through "Set up customer-owned storage on Amazon S3" to the end of "Create and connect your bucket". For Google Cloud Storage, work through "Set up customer-owned storage on Google Cloud Storage" to the end of "Create and test the bucket".